Meeting debrief is an agent idea in the Agent SDK workshop (anthropics/agent-sdk-workshop). It takes rough meeting notes and turns them into two outputs: action items and follow-up emails. The idea works with the workshop's existing tool library, using the `knowledge` and `schedule` tool categories, and it is paired with the `summarizer` and `writer` sub-agents.